A nightly job tags thousands of recipes with Claude for a cooking app. If an enforced spend limit is reached, the developer wants the Rust job to halt and alert someone, while other errors should merely skip that recipe. Broad error categories don't single out that one case.

API errors in the Claude API Rust SDK (`anthropic` crate, in beta) carry a code for specific failures. `error_code()` returns an `Option`, so compare it against `Some(&...)` with a value from `anthropic::error::ErrorCode`:

```rust
use anthropic::CallError;

match client.messages().create(params).await {
    Ok(message) => println!("{}", message.text()),
    Err(CallError::Api(error))
        if error.error_code() == Some(&anthropic::error::ErrorCode::EnforcedSpendLimitReached) =>
    {
        eprintln!("Spend limit reached: {error}");
    }
    Err(error) => eprintln!("Skipping recipe: {error:?}"),
}
```

The stop-and-alert logic goes in the guarded arm. The check is made on the error inside `CallError::Api`, and it avoids inspecting the message text, which code should never match on.